**We're done with our own S3 bucket for Enterprise Frontier Safeguards. What's the right order to unwind it through the Admin API?**

For Enterprise Frontier Safeguards (EFS, in beta) with a customer-owned Amazon S3 bucket, the Admin API teardown has four steps, and their order is fixed:

1. Detach the bucket from every workspace that uses it.
2. Keep the bucket while it drains, which is the period when its status is `draining`.
3. Delete the bucket's External Storage, which is Anthropic's record of the bucket.
4. Remove Anthropic's access by removing the bucket's IAM roles.

Removing access belongs at the very end. Leave both the bucket and Anthropic's roles in place until the External Storage delete has finished.